Fatima administers Claude for a university research group that works through AWS. While scripting a report of past agent runs, she has the signing working but cannot see where to say which workspace the report is about, since the URL holds only a region.

On Claude Platform on AWS, the workspace is identified by a header. A call to List Deployment Runs (Managed Agents beta) includes `anthropic-workspace-id: $ANTHROPIC_AWS_WORKSPACE_ID`:

```bash
curl https://aws-external-anthropic.$AWS_REGION.api.aws/v1/deployment_runs \
    -H 'anthropic-version: 2026-10-21' \
    -H 'anthropic-beta: managed-agents-2026-04-01' \
    --aws-sigv4 "aws:amz:$AWS_REGION:aws-external-anthropic" \
    --user "$AWS_ACCESS_KEY_ID:$AWS_SECRET_ACCESS_KEY" \
    -H "x-amz-security-token: $AWS_SESSION_TOKEN" \
    -H "anthropic-workspace-id: $ANTHROPIC_AWS_WORKSPACE_ID"
```

Fatima exports her workspace ID as `ANTHROPIC_AWS_WORKSPACE_ID` before running the command. With no `deployment_id` filter, the results cover all deployments in the workspace. Google Cloud (Anthropic managed) differs here, because its URL path contains the workspace ID.